An expense app needs three values from each receipt description: vendor, date and total. The developer asks Claude for them and receives a paragraph that contains all three, which the ledger code can't insert into its columns.

What the app needs is a JSON object with specific fields rather than prose that happens to hold the information. Tool use in the Claude API covers this case, because a tool schema enforces the shape. A schema is the developer's description of an operation and the form its inputs take.

The developer defines a tool for recording an expense, with vendor, date and total as its input fields, and passes it in the `tools` array. When Claude calls it, the response includes a `tool_use` block with the tool name and a JSON object of arguments, which the app reads directly.